**Quick throwaway agent for an experiment: is a lockfile really required?**

*I want to try a Managed Agents agent this afternoon and don't care about keeping it in version control.*

No lockfile is needed for that. The `ant` CLI syncs Managed Agents resources from files with `ant apply`, which records IDs in `claude-lock.json`, but one-off provisioning can bypass it. Create the agent with `ant beta:agents create <<'YAML'`, which takes the request body as YAML on stdin, and change it later with `ant beta:agents update --agent-id ... --version N`.

The cost is bookkeeping: tracking the resource IDs becomes your job. An agent created this way also can't be adopted by `ant apply` afterwards. If you later write a file describing it and apply that file, you get a second agent.